Tomasz organizes a sports club's season dinner. He had Claude draft an invitation to a very long list of members and pressed Open, but no email window appeared in Outlook. He wondered what, if anything, Anthropic hears about a failure like that.

Claude for M365 counts the press with a metric sent to Anthropic. When the user presses Open on an email draft that Claude wrote and Outlook doesn't open it, the metric can say which item the add-in counts as over Outlook's limits. The label comes from a fixed set of values: the subject, the number of recipients, one recipient's name or address, or the draft's HTML.

For Tomasz's invitation, it could indicate the number of recipients. The label travels only on that metric, so usage events and traces don't include it.